**Case study: a data-entry agent on Claude Platform on AWS**

A logistics team wanted Claude Fable 5.2 to key delivery records into an old desktop program. They chose computer use, the client-side tool through which Claude works a desktop with screenshots, mouse and keyboard while the application supplies the machine and performs each action.

**Choosing the form.** The team deployed on Claude Platform on AWS. Claude Fable 5.2, like Claude Mythos 5.2, rejects the earlier `computer_20251124` tool everywhere but Amazon Bedrock and takes the computer toolset wherever computer use is offered. For Claude Fable 5.2 that covers Claude Platform on AWS, so the toolset was the form to use.

**Building the environment.** Computer use requires a sandbox. The team installed the program in a dedicated virtual machine with minimal privileges; a similarly restricted container would also have met the requirement.

**Writing the code.** Their service was in TypeScript, so they began with the SDK's computer toolset class. The class is in beta, is also offered in Python, and parses each requested action and builds its result.

**Deciding about zoom.** All 17 member tools (the toolset's individual actions) are on by default. One engineer proposed disabling `zoom`, fearing it would shift click positions:

```json
{"type": "computer_toolset_20260801", "configs": {"zoom": {"enabled": false}}}
```

The `configs` map is the correct way to switch a member off, but the fear was unfounded. A `zoom` leaves coordinates in the pixel space of the full screenshots the application returns. The team kept `zoom` and checked instead that each screenshot already fit the model's image limits before it was sent.